**Design note: reducing Claude API spend for a multi-turn agent**

**Context.** Our agent runs on the Claude API, and its token bill is growing with usage. This plan follows the Claude Cookbook cost optimization checklist of August 9, 2026.

**Rejected options.** We will not begin by downgrading the model or by cutting use cases. The cookbook advises against both and recommends improving the architecture around the model to reach the Pareto frontier of intelligence and cost.

**Phase 0: baseline.** The agent must first work on a capable model. We then build an eval and measure a baseline. The cookbook's notebook treats Opus (`claude-opus-5`) as its default workhorse, but our task may warrant a higher or lower intelligence ceiling, so the baseline eval will guide the choice of starting model.

**Sequence.** After preparation, we apply one lever at a time in the checklist's order: prompt caching, input token management, agent-loop efficiency, output token management, the Batch API, and finally model selection and effort.

**Token work.** Three of those levers change how the agent handles tokens:

- *Input token management:* the model finds context by calling tools.
- *Agent-loop efficiency:* context is kept from compounding across turns.
- *Output token management:* generation is bound by tighter constraints.

**Acceptance.** Each change is compared with the Phase 0 baseline on both quality and cost. A cheaper tier is considered only at the last step, and only if it still clears our quality bar.